**Q: How should I account for a new cost-saving rule in a Claude API prompt? Is measuring the behavior change enough?**

It isn't. Charge the edit its own token mass at the real cache-adjusted price, meaning what those tokens actually cost given how often they are read from cache. A standing directive rides on every request, so its saving has to net positive against that recurring weight. One measured 650-character directive produced exactly the predicted behavior change and still only tied on cost, because its per-request mass canceled the saving. Use the rates for the model you run, since the price of a cache read differs by model, and judge the edit on net cost rather than on whether the behavior changed.